**I created a Managed Agents session with `initial_events=[]` and nothing happened. Is it broken?**

Nothing is broken. In Claude Managed Agents, `initial_events` is an optional list of events sent at the moment a session is created, and an empty list is treated exactly as if you had left the field out. A session created that way is registered with the status `idle` and does no work. Its sandbox, the isolated container where the agent's tools execute, is provisioned only when the session first needs it. To get the agent moving, send the idle session a `user.message` event afterwards. Alternatively, put at least one event in `initial_events` when you create the session, which starts the agent loop in that same call.